A pet-boarding booking assistant has an automation that resolves an encryption incident the moment one Claude request succeeds and reopens it the moment one fails. Its verdicts are wrong at both the start and the end of an incident.

For a customer-managed encryption key on Claude Platform, Messages API results trail the key's real state. After the key stops working, requests can go on succeeding for up to 1 hour. After a fix, an error can linger for a few minutes.

The automation needs two delays. When `external_key.failed` arrives through organization webhooks (Claude API, beta, header `webhooks-2026-10-07`) and a workspace's test request succeeds, it sends that request again an hour after the event before trusting the result. When a `cmek_key` error such as `cmek_key_disabled` appears just after someone repairs access, it waits a few minutes and tests again before declaring that the repair failed.